**Combining a file and a question in one message**

A plain string cannot carry an image or a PDF to Claude, because the Claude API reads a string-valued message as text. To put a file next to a question, change the message's `content` from a single string to a list of two content blocks. One block holds the image or PDF, and the other holds the text. In the Python below, `pdf_data` is a PDF already converted to base64 text:

```python
content = [
    {
        "type": "document",
        "source": {
            "type": "base64",
            "media_type": "application/pdf",
            "data": pdf_data,
        },
    },
    {"type": "text", "text": "What are the key findings in this document?"},
]
```